**Worked example: advancing in MCP without writing code**

Priya is a technical writer who wants a lasting role in the Model Context Protocol (MCP) project but does not plan to contribute code. Her options follow from the MCP contributor ladder in SEP-2148, created on 2026-01-15.

**First day.** She opens an issue about an unclear explanation and submits a pull request that rewrites it. That makes her a Contributor, the role held by anyone who contributes to MCP. It takes effect immediately and covers submitting issues and PRs and joining discussions.

**Does her work count?** Yes. The ladder recognizes four kinds of work as leading to advancement: code, specification work, documentation and community building. Priya's documentation fixes and the help she gives other community members fall under two of them.

**The next role.** Member is the role for established, active contributors, and it needs at least 2-3 months of meaningful contributions. Priya keeps contributing past that point, knowing that the period is a minimum and that advancement is discretionary.

**A parallel track.** Priya finds that community health interests her most, so she looks at Community Moderator. This role enforces the code of conduct, handles incidents and holds moderation rights on community platforms. It sits beside the main sequence of roles as a parallel track and has two conditions: Member status and an appointment. Becoming a Member satisfies the first condition only, so she would still need to be appointed before she could moderate.